**Letting the Anthropic SDK resume paused turns**

A developer who doesn't want to send resumption tokens back by hand can have the Anthropic SDK do it for the Claude API's Resumable Messages beta. The setup happens at client creation and includes a cap on resuming requests per turn. Go developers pass `betaresumption.WithResumes()`, and Rust developers use `beta_max_resumes()`. In Java the helper is `BetaAutoResumeInterceptor`, and in C# it is `BetaAutoResumeHandler`. TypeScript has `betaAutoResumeMiddleware()`, while the Python name is `BetaAutoResumeMiddleware`.